**Procedure: copy a new certificate to added MCP tunnel hosts**

Copying a new certificate is the task that follows every renewal or new certificate authority (CA) on the first Docker Compose host of a Claude Enterprise MCP tunnel. Handle one added host at a time:

1. Copy `data/tls.crt` and `data/tls.key` from the first host.
2. Give both files owner `65532` and mode `0600`, then delete any transfer copy.
3. Create both containers again.

Step 3 is needed because a running proxy doesn't see a file that was replaced by `mv` or `install`.